`DeleteFile`, `DeleteSkill`, `DeleteBatchInference`, `DeleteUserProfile`, `DeleteSession` and `DeleteAccountTelemetryDestination` each authorize an HTTP `DELETE` on Claude Platform on AWS. In the same order, their routes are `/v1/files/{id}`, `/v1/skills/{id}`, `/v1/messages/batches/{id}`, `/v1/user_profiles/{id}`, `/v1/sessions/{id}` and `/v1/organizations/telemetry_destinations/{id}`. These AWS IAM actions use the service prefix `aws-external-anthropic`, so the file action is written in full as `aws-external-anthropic:DeleteFile`.